Lucas, a freelance backend developer who uses Zsh, wants to see whether a Claude Code oddity follows him into a blank setup. His plan was to move `~/.claude` aside and remember to restore it later.

Nothing needs moving. In Bash or Zsh, with no Claude Code session running, two commands give him a session free of his own configuration:

```bash
mkdir -p ~/claude-clean/empty && cd ~/claude-clean/empty
CLAUDE_CONFIG_DIR=~/claude-clean/config claude --setting-sources user
```

The first line creates an empty working directory and enters it. The second points `CLAUDE_CONFIG_DIR` at a fresh directory in place of `~/.claude`, while `--setting-sources user` turns off project configuration. Written this way, the variable affects that single launch only, so there's nothing to unset afterward. Managed settings still apply in the clean session, and connectors load with a claude.ai login.